A wedding speech writer has kept the first half of a toast that broke off mid-stream, and its developer isn't sure where that text belongs in the retry. The answer depends on the model generation.

With Claude 4.5 models and earlier, such as Claude Haiku 4.5, the continuation is a new Messages API request in which the saved text begins a new assistant message. Streaming that request delivers the rest of the toast. In Python, with `partial` holding the saved text:

```python
messages = [
    {"role": "user", "content": "Write a toast for my sister's wedding."},
    {"role": "assistant", "content": partial},
]
```

Claude 4.6 and later models need a different layout: the partial text goes in a user message with an instruction, for example "Your previous response was interrupted and ended with [previous_response]. Continue from where you left off." Streams using structured outputs or strict tools shouldn't be continued at all; resend the request.